When a workload consists of many requests that each need a quick answer, such as sorting inputs into categories, deciding where a request should be routed, extracting values from text, or carrying out a subagent task, the Claude model designed for it is Claude Haiku 5.5. Anthropic released it on October 7, 2026 for high-volume, latency-sensitive use. Developers select it on the Claude API by the ID `claude-haiku-5-5`.